**I thought `retrieveMetadata` in the Anthropic TypeScript SDK was how you fetch a file from Claude's Files API, but I only see a name and a size. Where's the data?**

You called the method that describes the file. The Claude API TypeScript SDK keeps description and content apart: `client.files.retrieveMetadata(fileId)` returns fields such as `filename` and `size_bytes`, whereas `client.files.download(fileId)` delivers what is actually inside the file.

```typescript
const id = "file_011CNha8iCJcU1wXNR6q4V8w";

const meta = await client.files.retrieveMetadata(id);
console.log(meta.filename, meta.size_bytes);

const response = await client.files.download(id);
const content = Buffer.from(await response.arrayBuffer());
```

The download resolves to a response, so the bytes come from awaiting `response.arrayBuffer()`. With `client` as an `Anthropic` instance, both methods work on SDK 0.119.0 or later with no beta header.